Problem-first and tool-first are the two approaches to skill design named in Anthropic's "The Complete Guide to Building Skills for Claude". The guide explains them with a Home Depot analogy. A shopper may walk in with a problem, "I need to fix a kitchen cabinet", and an employee points to the right tools. Another shopper may pick out a new drill and ask how to use it for a specific job. The guide says most skills lean one direction, and that knowing which framing fits a use case helps in choosing the right pattern.